Footnote markers are the design goal for a museum-studies encyclopedia app: each statement in an answer should carry its own small numbers. The developer's data model assumes one answer string plus one list of references at the end, and a script guesses which reference belongs to which sentence.

The citations feature of the Claude API already returns that pairing. When documents are sent with `citations.enabled=true` to a model such as `claude-opus-5-6`, a response might include multiple text blocks. Each text block can contain a claim that Claude makes and a list of citations that support it.

The renderer should go through all the text blocks in order, print each block's text, and attach markers for the citations in that block's list. One claim may get several markers, since citations come as a list. The code should not assume that every block has citations.